A help desk product uses Claude Managed Agents, currently in beta, with a custom tool that adds internal notes to support tickets. The developer sees the agent request a note, and the call is marked as permitted, but no note appears. He had assumed that the platform would write it.

Custom tools are executed by the developer's application. Each call arrives as an `agent.custom_tool_use` event with an `evaluated_permission` value, which is the outcome of the tool's permission policy. A value of `allow` is the go-ahead, and it leaves two jobs for the application: run the tool, then send the result back to the session.

For this product, the handler sees `allow`, writes the note to the ticket, and returns the note ID as the custom tool result. It should not send a `user.tool_confirmation` for that call, because the API answers with a 400 error when the value is not `ask`.